**Q: `claude mcp add` went through without complaint, so my token must be valid. Why can't Claude Code use the server?**

A successful `claude mcp add` only means the configuration was saved. The command does not validate credentials, so even a placeholder such as `YOUR_GITHUB_PAT` is accepted, and the failure appears later, when Claude Code tries to connect to the MCP server.

Run `/mcp` in Claude Code to see the real state. A checkmark on the server's row means it connected. An ✘ appears instead when the credentials are bad, and the failure detail includes the HTTP status the server returned, for example a 401.